Consider a custom tool call that a Claude Managed Agents (beta) session emits during the seconds when a Rust client's stream is down. Reconnecting does not replay it, because a newly opened stream carries later events only, so a client that merely reopens the stream never sees that call. It does appear in the session's event history, along with events already processed, which the client skips by ID. The history is read through `list` with `auto_pager()`:

```rust
let events = client.beta().sessions().events();
let history = events.list(&session.id).auto_pager();
```